The C# SDK for the Claude Platform launched in beta on September 8, 2025, and is hosted on GitHub at `anthropics/anthropic-sdk-csharp`. It was the second of two client SDKs (software development kits) released close together. The PHP SDK came first, also in beta, on August 27, 2025, with its repository at `anthropics/anthropic-sdk-php`.